**Q: When the model I requested declines and Claude's beta Messages API retries on a substitute model, how do the different attempts show up in the usage breakdown?**

They appear as separate entries in `usage.iterations`. In a server-side fallback request, `BetaFallbackMessageIterationUsage` reports token usage for the fallback-model attempt. A hop is one model's attempt in the fallback chain. When a fallback hop's output is the returned message, the entry for the iteration that completed it carries this type in place of `message`, which makes it the terminal entry of a fallback-served turn. Other iterations look ordinary: a declined hop produces `message` entries, and so do the serving hop's earlier tool-loop iterations. A `message` entry can therefore belong to the fallback model's earlier work as well as to a hop that declined.